A bootcamp instructor is preparing a lesson on accessible interface components and writes a handout for students who use Claude. She wants to list exactly which documentation lookups become available once they install the add-on, spelled precisely so nobody gets confused.

The add-on is the React Aria plugin from the Claude marketplace, which provides tools for browsing the React Aria documentation. Its listing names three tools, and she copies them onto the handout as written:

```
list_react_aria_pages
get_react_aria_page_info
get_react_aria_page
```

One tool name begins with `list` and refers to pages in the plural, while the other two begin with `get` and refer to a single page. She points out that `get_react_aria_page_info` and `get_react_aria_page` are separate tools whose names differ only by the `_info` ending.